A public health team stored its style guide and past reports inside a shared project in Claude for Government Web. Their coordinator, Mei, has turned the project's instructions into a skill, a reusable lesson for one task, but the background documents still need a home that everyone can use.

Because Claude Desktop connected to Claude for Government has no shared projects, those reference files belong in a OneDrive or SharePoint folder that the whole team can open. Mei puts them there, following her agency's policies for sharing data.

Claude gets to them through the Microsoft 365 connector, available if the organization has set it up. A teammate connects it from **Plugins** in the sidebar by signing in with a Microsoft work account. With Microsoft 365 connected, Claude can read and search the files that each person can already open.